**Q: My Etsy descriptions are long and messy, but they have measurements and care instructions that buyers need. Will the Claude Etsy SEO plugin keep those if it rewrites them?**

Yes, according to its description. The `improve-description` skill in SEO Optimize Listing for Etsy, a plugin in the Claude marketplace, rewrites an Etsy listing description so that both buyers and Etsy search understand it. While doing so, it keeps every size, material, care, licence and delivery detail, which covers your measurements and care instructions. The skill is meant for when a seller asks to improve, rewrite or shorten a description, so asking to tidy up a long one falls within its intended use.